`endpoint_url`, a body parameter of the Claude API's Update a Telemetry Destination endpoint, sets the new base URL of the destination's OTLP/HTTP endpoint. It can be up to 2048 characters and follows the same rules as when a destination is created. If the new URL has a different hostname or port, every registered header is removed first, so the headers for the new endpoint belong in the same request. A URL that differs only in its path keeps the headers. With an example host and header name:

```json
{
  "endpoint_url": "https://otel-new.example.com",
  "headers": {"x-collector-token": "NEW_VALUE"}
}
```